A consultant has two readers for the same project: a client executive who will read one page, and an engineer who wants everything. She has just run the `/summarize` slash command in the research-agent demo from Anthropic's anthropics/claude-agent-sdk-demos repository and needs to know where the results go. The command tells Claude to create two files:

```text
files/reports/executive_summary_[timestamp].txt
files/reports/detailed_findings_[timestamp].txt
```

The first is a 1-page summary, suited to the executive. The second holds the full analysis, which is the one for the engineer. Both are `.txt` files with a timestamp in the name, and both are placed in `files/reports/`, the same folder where the demo's Report Writer creates its final PDF report in the main research workflow.